**How to Refresh Integrations in the litigation-legal Plugin**

In the anthropics/claude-for-legal repository, `/cold-start-interview` is the setup skill for the litigation-legal plugin. Its main job is to capture risk calibration, dispute landscape and house style in the practice profile CLAUDE.md, but it also serves to re-check available integrations. This is useful after you set up a new connector, such as a DMS, document storage, Gmail, scheduled-tasks or a CLM.

**Step 1: Run the skill with the integrations flag.**

```
/cold-start-interview --check-integrations
```

This re-scans the available MCP connectors and refreshes the `## Available integrations` table in the practice profile. The full interview is not repeated.

**Step 2: Read the status marks.** The skill gives Claude strict rules for probing. A ✓ may be reported only when an MCP tool call actually succeeded. A connector that is configured but untested gets ⚪, together with a one-line how-to for confirming it. A declaration in `.mcp.json` is never sufficient grounds for ✓, because reporting success on that basis misleads users into thinking something is wired up when it isn't.

**Step 3: Follow up on any ⚪ entry.** Use the one-line instruction shown with it to confirm the connector.

**If more than the integrations has changed,** use the skill's other flag:

```
/cold-start-interview --redo
```

The `--redo` flag re-runs the whole interview and overwrites the practice profile CLAUDE.md, so it fits the case where you want to redo the profile itself. A newly added connector calls only for `--check-integrations`.